**`BrowserCloseTabConfig`, `BrowserDoubleClickConfig` and `BrowserFileUploadConfig`**

`BrowserCloseTabConfig`, `BrowserDoubleClickConfig` and `BrowserFileUploadConfig` are objects in the Claude Messages API that hold config overrides for individual browser tools. `BrowserCloseTabConfig` covers the `close_tab` tool. `BrowserDoubleClickConfig` applies to `double_click`, and `BrowserFileUploadConfig` applies to `file_upload`. They are separate from the tools' input types, such as `BrowserCloseTabInput`, which describe the arguments of a call.